**Plugin scan is `errored` and `reason` is `null`. Is that a bug?**

*I expected a string from the Claude Plugins API explaining the error, and got `null`.*

It is a meaningful value. On an `errored` content scan, a `null` `reason` says that a compliance configuration, such as customer-managed encryption keys or zero data retention, prevented the scan. What to do depends on whether the configuration is still in place. While it is, no new scan can run, so store a new version of the plugin. That version is not scanned, and it reads `content_scan: null`. After the configuration is gone, get a new scan. Note the two different nulls: one is the `reason` field, and the other is the whole `content_scan` value.